# Decision guide: reaching Claude Code when you are away from the terminal

Three Claude Code features deal with sessions that are not in front of you. They differ in who sends messages and by what route.

**You want to steer a local session yourself from a phone or browser.** Choose Remote Control. It connects claude.ai/code or the Claude app for iOS and Android to a Claude Code session on your machine, so the computer must stay on and the `claude` process must keep running. It needs a Pro, Max, Ultra, Team, or Enterprise plan, and API keys are not supported. On Team and Enterprise, an Owner has to enable it first.

**You want Claude to react to chat messages while you are gone.** Choose Channels. Channels forward Telegram, Discord, or iMessage into a session, and Claude responds to the messages that arrive.

**You want Claude to contact your other sessions.** Choose cross-session messaging. It lets Claude message your sessions on other machines or your cloud sessions, which are sessions that run on cloud infrastructure instead of your computer.

**A time limit to plan around with Remote Control**

Trusted Devices is a requirement that can apply to Remote Control, and its check considers how old your sign-in is. The message `session expired for trusted-device check` tells you that the sign-in is more than 18 hours old. There are two ways to clear it. You can run `/login` in Claude Code, or you can confirm with Face ID, Touch ID, Windows Hello, or a passkey when claude.ai or the Claude mobile app prompts you.